**My agent on Claude Managed Agents needs to pull libraries from PyPI mid-task, but I switched the environment to `limited` networking. What do I flip?**

Set `allow_package_managers` to `true` in the environment's `networking` block. The `limited` policy is deny-by-default, and this flag defaults to `false`, so package registries stay closed until you turn it on. Once enabled, it permits registries such as PyPI and npm.

```json
{
  "networking": {
    "type": "limited",
    "allow_package_managers": true
  }
}
```

If you change this on an existing environment, the update applies only to new containers; sessions already running keep their original configuration. The flag adds no hosts for the `web_search` or `web_fetch` tools, which under `limited` networking follow `allowed_hosts` only.